**Q: I'm planning to add a lot of skills to Claude. Won't all those instructions get stuffed into the context window on every request?**

They won't, because Claude's skills work through progressive disclosure. A skill is a folder of instructions, scripts, and resources for a specialized task, and progressive disclosure means Claude determines which skills are relevant and loads the information it needs for the task at hand.

When you give Claude a task, it reviews the available skills, loads the relevant ones, and applies their instructions. This selective loading helps prevent context window overload. Skills also improve Claude's consistency, speed, and performance on many tasks.